**Q: What's the right order of steps to purge someone's Claude Code session data? Can I run it while they're still working?**

Close everything first. Sign in to the computer as that developer, quit Claude Desktop completely, and exit each Claude Code session in a terminal or editor. New prompts typed in a terminal session that's still open get saved after the purge. Then, in every environment where the developer uses Claude Code, such as Windows and WSL, stop background sessions and purge:

```bash
claude daemon stop --any
claude purge --all --yes
```

Drop `--yes` to see the deletion plan and confirm it first. `claude purge` requires v2.1.288 or later; on v2.1.126 through v2.1.287, the second command is `claude project purge --all --yes`. Some data, such as the Claude Desktop data folder, survives the purge.